**We run an MCP server for our team. Can it hand out skills as well, or do skills have to be folders on each developer's disk?**

An MCP server can provide skills to Claude Code, so local folders aren't the only route. Using skills from an MCP server requires Claude Code v2.1.331 or later. Skills that come from claude.ai connectors have a higher minimum, v2.1.347 or later.

Supporting files come from the server too: when a server-provided skill has them, Claude reads them from that server as MCP resources. Check your teammates' Claude Code versions against whichever of the two minimums matches how you deliver the skills.